Before adding a branch for an unfamiliar Claude API error code, a developer has three things to look up. Where the SDK keeps the code's class might differ from one code to another, and searching the SDK's source code for the class name settles that. Whether a particular method can return the code is stated in that method's doc comment, which names the class or constant for each code. The full list of codes is in the API reference under `ErrorDetails`.